Hana leads a mobile app team with a backlog of tickets that are already clearly written: the expected behavior is spelled out and nobody needs another meeting about them. She wants the coding to begin on those tickets while keeping a chance to check the result.

Linear, a product development system listed as "Powered by Claude" in the Claude Marketplace, addresses this under the heading "Move from issue to implementation." Its listing says teams can start coding work on well-defined issues and then review the resulting changes. Two details matter for Hana. The listing speaks of well-defined issues, which describes her clearly written tickets. It also pairs starting the work with reviewing it, so her team examines the changes that come out of the coding.